When one user writes a self-hosted environment's secret to `/etc/claude/environment-secret` with `umask 077` and a different user starts the Claude Code self-hosted runner, the runner can't open the file and exits. Nothing ties the secret to `/etc/claude`: the only requirement is that the runner process can read the path. So switch to the runner's user, make the directory and the file somewhere that user may write, and give the new path to `--environment-secret-file`. Self-hosted environments are a Team and Enterprise public beta. The message that identifies this problem is:

```
error: Failed to read environment secret file <path> (EACCES: permission denied, open '<path>')
```